**Planning a nightly batch job? Check your organization's limits first**

A nightly job built on batching won't run if Anthropic has restricted your organization so that it can only bill customers through linked billing, which is in beta on Claude Platform. The failure comes at the moment of creating the batch, as a `403 permission_error` from the Claude API without any error code. Organizations under that restriction have no access to Message Batches.